**What does the target channel need before I can fork a Claude thread into it? And can I just type its name?**

Pick the channel from Slack's `#` autocomplete, so that it reaches Claude as a channel mention. With the `!fork` command in Claude Tag (Claude in Slack), the cross-channel form is:

```text
@Claude !fork #channel <prompt>
```

The destination has to meet these requirements:

- It is a public channel.
- You are a member of it.
- Claude is a member of it. If it isn't, invite it first with `/invite @Claude`.

On Slack Enterprise Grid, a channel shared across workspaces doesn't work as a destination. The thread you fork from must also be in a public channel, with Claude already part of it.